**Choosing a practice command in the Claude for Legal law-student plugin**

The law-student plugin in Anthropic's Claude for Legal repository has several commands for practice and feedback. The right one depends on what you are preparing for and what you have already written.

*If you have a finished IRAC essay* (IRAC is the issue, rule, analysis, conclusion format), use `/law-student:irac-practice`. It grades the essay on structure, issues, rules and analysis.

*If you want comments on how a piece of writing is built,* use `/law-student:legal-writing`. Expect structural feedback only, since this command never rewrites your text.

*If you expect to be called on in class,* choose `/law-student:cold-call-prep`. It predicts your professor's questions and then drills them.

*If you want your answers challenged,* run `/law-student:socratic-drill`. The plugin poses a question, you answer, and it pushes back.

*If the task is memorization,* `/law-student:flashcards` will either generate Leitner-style flashcards or drill you on them.

*If you have past exams* and need to decide where to spend time, `/law-student:exam-forecast` analyzes them to forecast likely emphases.

*If the bar is ahead,* `/law-student:bar-prep-questions` gives questions aimed at your weak subjects, in either MBE (Multistate Bar Examination) or essay form.

Two pairs are easy to confuse. Both `irac-practice` and `legal-writing` respond to written work, but the first grades and the second comments on structure. Both `exam-forecast` and `bar-prep-questions` serve exam preparation, but the first works from past exams and the second targets weak subjects.